**A complete tool call followed by a token cutoff**

Sometimes a Claude turn contains a finished tool call and then runs into the output token cap. That call deserves a result, so `stop_reason` is the wrong thing to test when deciding whether to execute tools in a manual Messages API loop. The content itself is the better test. In the Claude Cookbook's Python loop for the image zoom tool, the response content is filtered for tool calls, and they are executed if the list is non-empty, capped turn or not. The filter condition is `block.type == "tool_use"`.

```python
tool_calls = [block for block in response.content if block.type == "tool_use"]
```